Loading a Claude Code plugin's settings from bash can follow a fixed sequence: use defaults or parse the settings file, check the values, stop if the plugin is turned off, and only then act on the configuration. That order comes from the complete example in the plugin-settings skill's parsing-techniques reference, part of Anthropic's plugin-dev toolkit. Before any of those steps, the script declares `#!/bin/bash`, runs `set -euo pipefail`, and keeps the file location in a variable, with the sample value `SETTINGS_FILE=".claude/my-plugin.local.md"`.